**Advisor consultations and the session budget**

Advisor consultations in a Claude Managed Agents (beta) multiagent session count against the session's budget, the hard cap on list cost (consumption priced at public list rates). They are priced at the advisor model's rates. Threads follow a parallel rule: each thread's consumption is priced at the model that served it. All of these costs count toward the one budget shared across the session.